Automating signing workflows and monitoring document status from an AI assistant both depend on permissions in one Claude marketplace connector. The listing puts it this way: "With the required permissions, it can automate signing workflows and monitor document status." The product described is the Zoho Sign MCP connector, which handles electronic signatures and document signing through natural-language requests.